**Planning a sync of plugin metadata into our internal catalog. How far does `read:compliance_org_data` get me, and whose rate limit am I spending?**

That scope on a Compliance Access Key opens the read endpoints of the Admin API's Plugins API, as long as the Compliance API is on. You can:

- list plugins and retrieve one
- list a plugin's versions, retrieve a version, and download its files
- list a plugin's installation settings and its shares
- list plugin marketplaces and retrieve one

Pace the sync against the Admin API's rate limits. Although the credential is a Compliance Access Key, these calls don't count against the Compliance API's limits. Each call reads a single organization, so covering several linked organizations takes separate requests.